An engineering lead, Oksana, finds her team's AI agent clever but unreliable. It writes decent code, yet it doesn't know the company's release steps or her team's naming habits, so its work needs redoing. Each developer keeps a personal notes file to compensate, and the copies have drifted apart.

Agent Skills were made for this gap: agents are increasingly capable but often lack the context to do real work reliably. A skill packages procedural knowledge, along with context specific to a company, a team or a user, into a portable, version-controlled folder that the agent loads on demand.

Oksana merges the scattered notes into a folder with a `SKILL.md` file, giving it a `name`, a `description` and the release instructions. She keeps the folder under version control so the team works from a single tracked copy.